**Q: Okay, this is my very first Zoom bot, and the endpoint settings are saved. How do I get the thing into my own Zoom so I can talk to it?**

Install it from the **Local Test** page. The Zoom plugin's chatbot setup example, part of the partner-built team-chat skill in Anthropic's knowledge-work-plugins repository, walks through it this way:

1. Open the **Local Test** page in Zoom Marketplace.
2. Click **Add App Now**.
3. Click **Allow**.
4. Open Zoom Team Chat.
5. In any channel, type your slash command followed by `help`.

A slash command is the trigger you set for the bot in Marketplace. The example's is `/mybot`, so the message to send is:

```
/mybot help
```

The bot should reply with its help message, which in the sample lists the commands `help`, `ping` and `demo`.